**Seeing whether a server holds up under a crowd**

Priya maintains a Model Context Protocol (MCP) server for her company's product catalogue. It answers single calls well, but she wants to know what happens when many arrive together. She has begun a throwaway script and is already stuck reproducing the headers and the OAuth sign-in.

The MCP Inspector's load testing feature makes that script unnecessary. The Inspector aims one of its own connections at the server and keeps calling it, repeatedly and concurrently, so the transport, headers and OAuth do not need to be rebuilt elsewhere. The traffic can be a single tool or a weighted mix of tools, resources and prompts. Priya can start a run from the web client, the CLI or mcpdo. When it ends, she gets one summary of latency and error rate that shows how her server behaves under concurrent or sustained traffic.